**Can we set up view-only Security Center access on a HIPAA-ready Enterprise plan?**

*Our claude.ai organization is on that plan. I want a teammate to read the Security posture page and nothing more.*

Not through a custom role on that plan. View-only access comes from **Can view**, a setting in the **Security posture** row on a custom role's **Admin permissions** tab, and organizations on a HIPAA-ready Enterprise plan don't have that row. **Can manage** belongs to the same row, so it's missing too.

Without the row, only three roles reach the page: **Owner**, **Primary owner**, and a custom role with **Owner access**. Each of them carries the full set of abilities there: seeing the page, attesting, clearing attestations, and turning the page off and on. None of them is read-only.